Luis asked Claude to rework a signup page on his cloud VM, and the project's dev server is now running there. He wants to click through the new page in the browser on his laptop.

He's in a Claude Desktop SSH session, which means Claude Code runs on the remote machine while he works in Desktop on his own computer. The dev server lives on the VM along with the code, while the browser is on the laptop. To open the remote machine's dev server in his browser, Luis forwards the dev server's port to his computer. Desktop turns off port forwarding on its own connection to the remote machine, so he shouldn't assume that the session has already forwarded the port for him.